The comp-analysis skill belongs to the HR plugin, whose folder is `human-resources` in Anthropic's GitHub repository anthropics/knowledge-work-plugins. It analyzes compensation in three ways: benchmarking, band placement and equity modeling. The skill helps compare pay against market data for hiring, retention and equity planning. The HR plugin is a people operations plugin designed primarily for Cowork, Anthropic's agentic desktop application, and it also works in Claude Code.